`anthropic-ratelimit-requests-limit`, `anthropic-ratelimit-requests-remaining`, and `anthropic-ratelimit-requests-reset` describe the rate-limit budget that a Claude Tag API request was checked against. After that check, they appear whatever the response status is. Requests refused earlier get none of the three. Examples are a wrong key, scope, or headers, an organization that lacks the API (every request returns `404`), and an access error for an organization that isn't enabled for changes or has a restricted compliance configuration. The API is a beta for Claude Enterprise organizations only.